An architecture firm's assistant launches three 3D renders at once and has a tool to cancel any of them. Claude needs to know which render to cancel and which finished image belongs to which request.

With async tools on the Claude API, on a model that supports them, the answer lies in the running result, the immediate reply to a slow custom tool call. Its `content` should say that the work is still running and identify the work:

```json
{
  "type": "tool_result",
  "tool_use_id": "toolu_01",
  "content": "Started job 12. The render is still running.",
  "status": "running"
}
```

Claude needs that job ID if another tool, such as the cancel tool, accepts one. Because several calls are running together, the firm also repeats the ID in each late result, the output sent afterward. That can help Claude match output to the right call.